**confirm-with-suppliers**

confirm-with-suppliers is a skill of the itinovo CRM plugin in the Claude marketplace. It asks suppliers to confirm the services of trips already sold in itinovo, a CRM for travel agencies, tour operators and DMCs. It also chases the answers still missing and records what a supplier confirmed: code, price, option, cancellation terms and payment dates.